Leaving the advisor's Schwab alert inbox as it was found is one aim of the Claude for Financial Advisors plugin's rules for reading Schwab. All Schwab tools read, but one has a side effect: any alert it returns gets marked as viewed, in the advisor's name. Claude is told not to use it for filling fields, and to reserve it for an advisor's question about what an alert says, with a warning about the viewed mark given beforehand. The tool in question is `schwab-as-list-alert-details`.